A bike-share operator's dispatch helper checks dock counts one station at a time, sending each result back through Claude before asking for the next. The developer wants a single pass that returns only the empty stations, and also has to write a short fact sheet on whatever gets adopted.

Programmatic tool calling on Claude Platform does this job. Claude writes code that calls the station tool inside a code execution container and filters the results before they reach its context. It is used through the Messages API on a supported model, with the code execution tool at version `code_execution_20260120` or later.

The fact sheet should record two statuses exactly. For zero data retention the feature is "Not eligible", and for HIPAA it is also "Not eligible". A workload that depends on either arrangement cannot rely on this feature and should not be assumed to be covered.